While scoping a Model Context Protocol (MCP) server over her company's Workflows for Google Cloud jobs, engineering manager Nadia has budgeted weeks for a job database, a status tracker and new monitoring.

SEP-1686, the MCP Tasks proposal created 2025-10-20, suggests a smaller project. It stated that server implementers wrapping an existing workflow system don't need to build new state management, persistence or monitoring infrastructure. They can concentrate on mapping their existing APIs to tasks, durable state machines that wrap a request for polling and deferred result retrieval. The workflow service keeps managing its own state, which avoids two alternatives: relying on an agent to poll, or building an MCP server that does nothing but poll another service.

Nadia should plan against the current specification. SEP-1686 preserves the experimental feature shipped in `2025-11-25`, and the draft specification moves tasks into the `io.modelcontextprotocol/tasks` extension (SEP-2663).